# Worked example: compacting a Haiku 5.5 session earlier in Claude Code

A developer uses Claude Code on the Anthropic API and switches to Haiku with `/model haiku`. On the Anthropic API that alias resolves to Haiku 5.5, which gets the 1 million token context window whatever plan the account is on.

The large window comes with a pricing step. When the prompt of a Haiku 5.5 request is longer than 100K tokens, each token costs more than in a shorter request. A Haiku 5.5 session left at its default compacts near 400K tokens, or later in some cases, so a long conversation can send many requests above the 100K line before Claude Code compacts it.

The developer wants compaction sooner, so she shrinks the auto-compact window, the setting for how full the context can get before Claude Code compacts the conversation:

```text
/autocompact 150k
```

Claude Code applies the size to the running session and stores it in her user settings under Haiku 5.5 in `modelSettings`, so her later Haiku 5.5 sessions use it too.

She could have typed the same size in two other ways. `/autocompact 150000` gives a plain token count, and `/autocompact 150` works because the command reads a bare number between 100 and 1000 as thousands. The smallest window the command accepts is 100K tokens.

One situation would change the outcome. If a higher-priority settings scope, such as her organization's managed settings, defined a window for Haiku 5.5 or for all models, `/autocompact 150k` would still save her value, but the session would stay on that scope's window, and the command's output would tell her so.